Human review is the designed outcome for any OpenShell policy proposal involving credentialed reach or a capability change. A proposal for a host with no credential in scope can be approved automatically, provided the opt-in setting has been switched from its `manual` default, for example for one sandbox:

```
openshell settings set <name> proposal_approval_mode auto
```

For REST APIs, the prover that checks proposals can state exactly which method was added on which path, and for that reason NVIDIA's Policy Advisor guide (v0.1.2) has the agent prefer L7 REST rules.